**Q: I'm new to asset management. Why would a firm like T. Rowe Price want Claude in the first place? What is it hoping to get?**

The reason lies in how the firm invests. T. Rowe Price is an active manager, so its investment decisions rest on its own fundamental research. In that work, analysts and portfolio managers read and evaluate large volumes of information, then apply their judgment to reach a view. When T. Rowe Price and Anthropic announced the expansion of Claude across the firm's investment organization on September 10, 2026, the firm's goal in using Claude was to give those analysts and portfolio managers more capacity for this type of work.